**Claude apps gateway for Claude Code managed settings**

A Claude apps gateway is a self-hosted component that can deliver server-managed settings (remotely fetched organization policy) to Claude Code for gateway sign-ins. It gives deployments on Amazon Bedrock, Google Cloud's Agent Platform, or Microsoft Foundry the same remote delivery that Teams and Enterprise plans get from the claude.ai admin console. Those deployments can instead choose a file-based mechanism (`managed-settings.json`) or an OS-level one (macOS plist or Windows registry).